Climbers at a bouldering gym photograph a wall and ask an iPhone app to describe the holds. The developer has started on a helper that repackages each photo into whatever shape Anthropic's API expects.

He can delete it. Claude for Foundation Models, the beta Swift package that makes Claude available in Apple's Foundation Models framework on iOS 27 and the other OS 27 betas, converts images to the Claude API's image format itself. The app passes image content through the framework's standard session API on its `LanguageModelSession`.

The condition is the model. Each `ClaudeModel` declares capabilities, a list of what it accepts, and those that include image input declare the framework's vision capability. The photos must still meet the Claude API's image requirements, described in Claude Platform's Vision documentation.